**Measuring an MCP tool's latency under concurrent calls**

To see how quickly an MCP server answers many simultaneous requests, and how often they fail, a developer needs repeated, concurrent calls followed by a summary rather than one result. The MCP Inspector CLI provides this through `--load`, which can target a single tool or a weighted mix of tools, resources and prompts. Below, `--load-concurrency 20` holds 20 calls in flight, `--load-duration 30` runs for 30 seconds, and `--load-max-p99 250` fails the job when 99th-percentile latency exceeds 250 ms.

```bash
mcp-inspector --cli node build/index.js --method tools/call --tool-name search \
  --tool-arg query=mcp --load --load-concurrency 20 --load-duration 30 --load-max-p99 250
```